**Q: My manager said we're "getting Claude Tag." What is that, a chatbot in Slack?**

Claude Tag is Claude working inside your team's Slack channels, and it has its own accounts in the tools your team uses. You bring it in the way you would bring in a colleague: tag Claude in a message and say what you need. Claude Tag then picks up the work and follows through in that thread. So the closer comparison is a coworker who takes on tasks in Slack and has its own logins to team tools. Claude Tag requires a Team or Enterprise plan.